**Running Claude Code on Amazon Bedrock, and my cache token counts sit at zero. I figured prompt caching works the same for every model there?**

It doesn't. On Amazon Bedrock, three things vary by model: whether prompt caching is supported, the minimum cacheable prefix length (the prefix is the start of the request that the cache matches on), and whether the one-hour time to live (TTL) is available.

When cache token counts stay at zero, check the supported models, regions, and limits in the Amazon Bedrock documentation: https://docs.aws.amazon.com/bedrock/latest/userguide/prompt-caching.html#prompt-caching-models

The same check matters before you request a one-hour cache. Claude Code defaults to five minutes on cloud providers, and the hour you request by setting `promptCacheTtl` to `1h` depends on the model offering it.